**Does Claude contact Wolfram Alpha by itself?**

*I figured that once I list a Wolfram Alpha tool in my API request, Claude makes the web call on its own. Correct?*

No. In the Claude Cookbook's Wolfram Alpha recipe (April 3, 2024), Claude produces a request that names the tool and supplies its input, and your Python application executes it. A small dispatcher does the routing:

```python
def process_tool_call(tool_name, tool_input):
    if tool_name == "wolfram_alpha":
        return wolfram_alpha_query(tool_input["search_query"])
```

The function checks whether the requested tool is `wolfram_alpha`, pulls the `search_query` string out of the input Claude provided, and hands it to `wolfram_alpha_query`, the recipe's own function that sends the HTTP request to the Wolfram Alpha LLM API. Your code then returns that output to Claude in a follow-up API call.